Whether to look at the parent workspace or to open claude.ai depends on what an audit found missing. For an absent Slack channel, the answer lies in its workspace, which the channel follows because it holds no settings. For an absent Enterprise Grid workspace, an administrator checks claude.ai. Both omissions share a cause: items that aren't set up don't show in the lists of the Claude Tag API, which is a beta offered only to Claude Enterprise organizations.